`@anthropic-ai/claude-agent-sdk/core` is an entry point of the TypeScript Agent SDK meant for applications that bundle the SDK together with their own dependencies. Such applications import from it instead of the package root, `@anthropic-ai/claude-agent-sdk`. The `/core` entry requires TypeScript Agent SDK v0.3.282 or later, and its types require TypeScript 5.0 or later.

```typescript
import { query } from "@anthropic-ai/claude-agent-sdk/core";
```